"Cognitive derivatives" is the term Christel Buchanan, CEO of the no-code platform ChatAndBuild, used for financial instruments based on agent performance, which she said the company was creating. She invited readers of Anthropic's case study to imagine AI agent futures markets or insurance products for cognitive assets. Buchanan also said, "Linguistic diversity is becoming a competitive advantage, challenging English dominance in AI."